**Confirming a device is in third-party mode**

During a migration from Claude Enterprise, an admin may need to know whether a particular computer has really switched to Claude Desktop on 3P, the deployment that uses a cloud provider such as Amazon Bedrock or Microsoft Foundry for inference. The app can answer this itself. Open the Help menu, go to Troubleshooting, and select Generate Diagnostic Report. The export contains the answer in a file named `deployment-mode.txt`.